The parent organization, which a company with Claude Enterprise normally has, is where single sign-on is set up for all of its linked organizations. Those linked organizations can be Claude Console or Claude Enterprise organizations. Some features are also controlled at this level: the Compliance API, for example, is turned on once for the parent and then applies to every linked organization.